**What screenshot resolution should I send Claude Sonnet 5 for computer use if cost matters?**

*We'll run a lot of computer use sessions and spend is tight. Where should I start, and how low can I go?*

A sensible starting point is 1080p. Anthropic's internal computer use testing found that images at that resolution balance performance and cost well on Claude Sonnet 5. If your workload is particularly cost-sensitive, try 720p or 1366×768, which cost less and still perform strongly. Run your own tests to find the ideal settings for your use case. Resolution isn't the only thing to vary: experimenting with effort, the parameter that trades intelligence against token spend, can also help tune how Claude Sonnet 5 behaves.